A financial modeler has been told to export the figures for the table at the foot of a new coverage report's first page. His spreadsheet has dozens of lines, and he needs to know which ones belong.

The report template in the initiating-coverage skill, part of the equity-research plugin in Anthropic's anthropics/financial-services repository, specifies nine rows for the Page 1 financial and valuation metrics table, in this order:

```
Revenue ($M)
Revenue Growth (%)
Gross Margin (%)
EBITDA ($M)
EBITDA Margin (%)
EPS ($)
P/E (x)
EV/Revenue (x)
EV/EBITDA (x)
```

Revenue and EBITDA appear in millions of dollars, while growth and the two margins are percentages. EPS is in dollars. The last three rows are valuation multiples, marked with (x). The table ends with the line "Source: Company data, [Firm Name] estimates."